SEO & GEO & AEO Optimizer - Automations.app is a plugin listed on the claude.com marketplace. It provides 19 skills, which its listing groups around four areas: technical SEO (search engine optimization), GEO, AEO and AI search readiness. The listing describes the skills as covering site checks such as robots.txt, sitemaps and schema, along with link work, content planning and article briefs.